Add Workspace To Service Account is a beta endpoint of the Claude API that adds a workspace to an organization's service account. It is a `POST` request, with the service account's ID in the path:

```
POST /v1/organizations/service_accounts/{service_account_id}/workspaces
```

The caller needs an OAuth access token with the `org:admin` scope. Admin API keys are not accepted for this endpoint.